**Q: How do I find out that the Claude Code self-hosted orchestrator process itself has died?**

Add `ClaudeOrchestratorAbsent`, a critical Prometheus alert that fires when no orchestrator in the namespace has been scraped for 5 minutes:

```yaml
- alert: ClaudeOrchestratorAbsent
  expr: absent(claude_code_self_hosted_orchestrator_connected{namespace="claude-runners"})
  for: 5m
  labels: {severity: critical}
```

Swap `claude-runners` for the namespace your orchestrator runs in. The rule is for on-demand runners only. The orchestrator starts runners as sessions queue, so while it is down no on-demand runner starts and sessions wait. When the alert fires, check the orchestrator workload first. If the workload is running, check its scrape target. Self-hosted environments for Claude Code are in public beta on Team and Enterprise plans.